A help-desk software vendor sends Claude requests for forty retailers through one Google Cloud project. Its team worries that if one retailer's traffic causes a problem, nothing will separate that retailer from the other thirty-nine.

On an Enterprise Frontier Safeguards (EFS) platform for Claude models on Google Cloud (Google managed), user profiles provide that separation. EFS is in beta (Preview on Google Cloud) and stores retained prompts and responses in the vendor's own bucket. Each end customer, meaning each retailer, has its own user profile in the vendor's Anthropic organization. The vendor sends that profile's ID on every request it makes for that retailer.

All requests still pass through the vendor's Google Cloud project, but an issue with one retailer can be isolated from the others. Onboarding is done once per end customer.